The `talent-scan` command in the chief of staff agent example of Anthropic's `anthropics/claude-cookbooks` repository gives Claude a numbered list of six items to analyze and report on:

```
Analyze and report on:
1. Talent availability in target markets
2. Competitive salary ranges
3. Required skills and experience levels
4. Estimated time to hire
5. Recommended sourcing channels
6. Top candidate profiles (if using GitHub)
```

Five of these items carry no condition. The sixth, top candidate profiles, applies only if GitHub is being used.